**Can I mine Sealed Safety Data for debugging? It includes model reasoning, which would be handy.**

No. Sealed Safety Data does contain prompts, responses, and model reasoning, but Enterprise Frontier Safeguards (EFS, currently in beta) stores it encrypted in Anthropic's format, and your team can't read it. Owning the bucket where it sits doesn't change that. The data is there for automated safety monitoring, not for your developers.

For something your team can open, look at a different EFS category, Transcripts. A Transcript is a copy of a prompt and response that Anthropic writes in a form your team can read.